After a week of customer calls, a sales trainer wants Claude to work with the recordings and summaries from those sessions. He asks the colleague who set up the plugin which connection handles that and what address it talks to.

In the Zoom Plugin for Claude, from Anthropic's knowledge-work-plugins repository, the answer is the `zoom-mcp` connector. It is the main Zoom MCP server, a Zoom-hosted service that gives Claude live tools, and it serves workflows for meetings, recordings, summaries, and meeting assets. Its endpoint is `https://mcp-us.zoom.us/mcp/zoom/streamable`.

The connector is already defined in the plugin's `.mcp.json`, and it expects a bearer token in an environment variable:

```bash
export ZOOM_MCP_ACCESS_TOKEN="your_zoom_user_oauth_access_token"
```

Once the token is set, his colleague restarts Claude Code or re-enables the plugin so the server starts with the new value.